**Git and GitHub through the self-hosted Agent Proxy**

The self-hosted Agent Proxy is a public beta proxy that you run between Claude Code sessions in a self-hosted environment and the services they call. Git over SSH doesn't work through it, and neither does GitHub's GraphQL API. Other git and GitHub access needs setup. For example, an HTTPS git clone is refused when no Claude Tag bundle or directly added connector or domain allows the host, unless the clone uses Anthropic-managed git.